**Q: My agent has a handful of tools, and I passed one more in a Managed Agents session override, assuming it would be appended. Now the session has only that one tool. Bug?**

That is the intended behavior. In Claude Managed Agents (beta), any value you set in an `agent_with_overrides` object, the form of `agent` that customizes a single session, replaces the agent's value in full. Overrides are never merged with the agent's configuration.

To grant an extra tool, write a `tools` override that lists every tool the session should have: the agent's existing ones plus the addition. Full replacement also governs `model`, `system`, `mcp_servers`, and `skills`. Only the fields you omit are inherited from the referenced agent version.